Fine-grained tool streaming can be chosen for one custom tool in a Claude API request while another tool stays on standard buffered streaming, because the choice is made in each tool's definition. The property is `eager_input_streaming`: `true` turns on fine-grained input streaming and `false` retains the buffered behavior. It is restricted to user-defined tools. Tools that Anthropic provides, for example web search, bash or the text editor, don't have this option.